A game studio generates character dialogue with Claude from several services. Some use the Anthropic SDK and one uses the OpenAI SDK. Latency numbers are scattered across separate log files, and the studio is choosing a single tool to view them in.

Its shortlist of Elastic, Grafana Cloud, and Honeycomb consists entirely of partner platforms that can receive Claude's OpenTelemetry traces over the OpenTelemetry Protocol (OTLP). Elastic offers observability built on open source, Grafana Cloud is a fully managed open observability platform, and Honeycomb is an observability platform. A trace is the complete record of one request.

API tracing fits the mixed codebase because it covers any client, including the OpenAI SDK. Someone with the Admin permission adds a destination in the Claude Console or Admin API. It works on the Claude API, Claude Platform on AWS, and Claude Models on Google Cloud (Anthropic managed).